**In `/math-proof:siege`, my main Claude Code session does the proving and just hands side calculations to sub-agents, right?**

No. In `/math-proof:siege`, the multi-agent skill of Anthropic's math-proof plugin for Claude Code, your session does no mathematics itself. Its job is to run rounds of sub-agents for hours, and each sub-agent starts fresh. A round works like this: a sub-agent acting as judge writes a few self-contained questions, and independent worker sub-agents answer them in parallel. The judge also maintains a ledger that tracks what has been proved, what has been refuted and what remains open. The skill in which Claude works the problem directly in your session is the other one, `/math-proof:solo`.